To see which certificate authority (CA) a Helm-deployed MCP tunnel in Claude Enterprise uses (release 3.0.0 or later, without your own server certificate), print the CA's fingerprint from the cluster:

```bash
kubectl -n mcp-tunnel get secret mcp-tunnel -o jsonpath='{.data.ca\.crt}' | base64 -d |
  openssl x509 -noout -fingerprint -sha256 | cut -d= -f2 | tr -d : | tr A-F a-f
```

The `base64 -d` stage is there because the certificate is stored base64-encoded. Its location is the `ca.crt` key of the secret named `mcp-tunnel` in the namespace of the same name; an install named differently uses its own name in both places.